You ran your `run_command` tool, returned its output to the Claude API with a short comment appended, and the request failed. Claude had also directly called the server tool `web_fetch` in that turn, and the fetch was still deferred. The appended comment closed the turn, leaving the fetch unresolved and producing this message:

```text
`web_fetch` tool use with id `srvtoolu_...` was found without a corresponding `web_fetch_tool_result` block
```

Remove the comment so that the user message holds only client `tool_result` blocks.